**Q: Which organizations have to go through support to change from Internal use to Customer use?**

Anthropic support handles some of these switches in place of the Verification Portal. Examples include organizations whose company has accepted the terms for Enterprise Frontier Safeguards (EFS, in beta), organizations with Cyber Verification Program access, and organizations with any form of zero data retention. The list isn't exhaustive.

**Internal use** means only your team uses Claude, while **Customer use** means people outside your business use your product or service. Before you ask for the change, note that moving to **Customer use** ends access that's only for internal use and can block some requests, and you can't switch back yourself.